**Which permission posts where in Teams**

A help desk lead would like Claude Desktop to reply in an ongoing Teams conversation with a technician, announce an outage in the team's channel, and open a fresh conversation with someone she has never messaged. She assumed one setting would cover everything.

The Microsoft 365 connector in Claude for Government splits Teams writing into three permissions:

| Permission | What Claude can do |
| - | - |
| `ChatMessage.Send` | Send messages in the member's existing Teams chats |
| `ChannelMessage.Send` | Post messages to Teams channels |
| `Chat.Create` | Start new Teams chats |

Her reply to the technician uses `ChatMessage.Send`, the outage notice uses `ChannelMessage.Send`, and starting the new conversation uses `Chat.Create`. A tenant administrator selects the wanted permissions under **Access** on the **Microsoft 365** card of the Config page, and each must also be added and approved on the Entra app registration.